Containers are down on the server of a piano-tuning and repair chain, but the keys from its breached link to Claude are still on disk, and a job still fires once a day. For a compromised MCP tunnel in Claude Enterprise that runs on Docker Compose, deal with those two leftovers in order.

First, remove the daily renewal, unless you will reuse the directory. A directory isn't reused if the tunnel's banner said "This is a beta tunnel."

Next, delete the stored credentials, which live in `data/`:

```bash
sudo rm -r /path/to/mcp-tunnel/data
```

Replace the path with this install's own directory, and write it in full so that other directories named `data` aren't deleted. If your security team needs evidence, put one copy in encrypted offline storage before you run the command, and keep it.